An operations analyst has a queue of departments asking for automation, but each request waits on a full work week of studying how the department does its job today. He wonders whether anyone has shortened that first step.

MVB Bank did, according to Anthropic's MVB Bank case study. With Claude, the bank cut process improvement reviews from 40 hours to 2 hours. The case study ties this to two effects. Each new automation starts sooner, because the review in front of it is shorter. Each one also builds on assets the bank already governs. At MVB, a "digital worker," a reusable automation, guides a team through mapping its process, spots where it can improve and recommends solutions from the technology and digital workers MVB already has. For the analyst, the comparable figure is the review itself: 40 hours before, 2 hours after.